Plugin versions, one of the five resources in the Claude Enterprise Plugins API, lives at `/v1/organizations/plugins/{plugin_id}/versions`. A `GET` on that path returns the plugin's version history, and a `POST` uploads a new version. Two longer paths address a single version:

```
GET /v1/organizations/plugins/{plugin_id}/versions/{version}
GET /v1/organizations/plugins/{plugin_id}/versions/{version}/content
```

The first looks the version up, and the second downloads its files.